# Design Note: Staging a Contract Summarization Project with Claude

**Context.** A team wants short summaries of its contracts from Claude. This note takes its order of work from the Claude Cookbook guide "Summarization with Claude", written by Alexander Bricken and published on August 7, 2024. That guide emphasizes legal documents because their length, fine print and terminology make them tedious to read, which matches the team's material.

**Order of techniques.** Work begins with the simplest method and adds sophistication in stages:

1. Basic summarization
2. Multi-shot basic summarization
3. Advanced techniques
4. Summary Indexed Documents, an advanced RAG (retrieval-augmented generation) approach

Two further stages come after the techniques: evaluations, which measure the quality of the summaries, and iterative improvement, which refines performance over repeated rounds.

**Evaluation design.** The team considered relying on ROUGE scores alone and decided against it. ROUGE is a traditional empirical method for scoring summaries and remains in the plan because it is useful. Its weakness is nuance: coherence, factual accuracy and relevance are aspects it is limited in capturing, and the team cares about all three in a contract summary.

The evaluation therefore mixes three sources of evidence, as the guide does. Automated metrics supply numeric scores, regular expressions check for patterns in the output, and task-specific criteria express what this team expects from a contract summary. The mix is meant to be adjusted for each summarization task, since a tailored combination of techniques is often the most effective approach. A second project on a different kind of document would choose its own combination.